**Q: Hi! I figured the domain and the token both go in the proxy's YAML for my Claude MCP tunnel, but I see no token field. What goes where?**

They go to different containers. In the MCP tunnels quickstart (research preview on Claude Platform), the domain fills `tunnel_domain` in the proxy config:

```yaml
listen_addr: ":8080"
tunnel_domain: ${TUNNEL_DOMAIN}
```

The token reaches `cloudflared` through the `TUNNEL_TOKEN` environment variable, as these lines of its Docker Compose service show:

```yaml
command: tunnel --no-autoupdate run --url http://localhost:8080
environment:
  - TUNNEL_TOKEN
network_mode: "service:mcp-proxy"
```

Port 8080 ties the two together. The proxy listens on `:8080`, and `cloudflared` points at `http://localhost:8080` while using `network_mode: "service:mcp-proxy"`.